**What actually happens when one of our users connects to an OAuth-protected MCP server that we manage in Claude Desktop? Do they paste a token somewhere?**

No token gets pasted. For a remote managed MCP server (one that an administrator adds for the organization) that uses OAuth, Claude Desktop signs each user in through the browser. The user clicks **Add** or **Connect** and then signs in to the server's identity provider, meaning the OAuth service that the server's vendor runs, such as Google or Box. Claude Desktop takes the resulting token and stores it encrypted on that user's device. What the administrator has to configure beforehand depends on the identity provider.